**Interview prompt: designing an eval for an incident-response agent**

*Prompt for the candidate.* A company runs an agent on the Claude API that investigates failing background jobs over many turns, reading logs and source files through tools. The company wants an eval, meaning a set of test cases plus a grader that scores the agent's output, to compare two system prompts. How should the cases be built?

*What a strong answer covers.*

The candidate asks what the case prompt gives away. A draft such as "the nightly export crashes with this log line, see this file" has already done the investigation. When the log line, the failing test's name or the file is in the prompt, the score shows whether the model can read a hint, and says little about whether it can find one.

A better case opens with the symptom that a user would plausibly report, for instance "last night's export never arrived", and the agent must fetch everything else.

Interaction shape, meaning single-turn versus long multi-turn or agentic, should come up next. This agent works over many steps, and effects that emerge only in such settings will not show in a single-turn eval. The limit runs the other way as well: an agentic eval misses effects peculiar to single-turn use. If the eval's shape plainly differs from production, that gets stated up front.

*Follow-up: "Can the eval tell us why one prompt wins?"* Only if cases isolate capabilities. A case that demands retrieval, reasoning and formatting at once shows 0 as soon as any one of the three breaks. That is acceptable for a headline number, but explaining the difference between variants takes one capability per case.